`subscribeWithView(hwnd, aspect, resolution)` is the canvas method that subscribes an app to a user's video in the Windows Zoom Video SDK. The canvas is a per-user object of type `IZoomVideoSDKCanvas`, reached from an `IZoomVideoSDKUser` with `GetVideoCanvas()`. The SDK Architecture Pattern guide, part of the video-sdk skill in the partner-built Zoom plugin in Anthropic's knowledge-work-plugins repository, chains the two calls into one line:

```cpp
user->GetVideoCanvas()->subscribeWithView(hwnd, aspect, resolution);
```